**Lab exercise: count the thinking rounds in a tool loop (Claude Messages API, Python SDK)**

Interleaved thinking is reasoning that Claude does between tool calls. This exercise measures how often Claude Opus 5.6 uses it. It assumes that `tools` and `messages` hold your tool definitions and the conversation so far.

**Step 1.** Run this request at each pass of your loop, and append each response whole, with its thinking blocks, before you add the tool result.

```python
response = client.messages.create(
    model="claude-opus-5-6",
    max_tokens=16000,
    thinking={"type": "adaptive", "display": "summarized"},
    tools=tools,
    messages=messages,
)
thought = any(
    block.type == "thinking" and block.thinking for block in response.content
)
print(f"Visible thinking in this response: {thought}")
```

**Step 2.** Note the passes that print `False`. Some are expected, because with adaptive thinking Opus 5.6 determines when a result needs more thought, and it frequently omits thinking if the next call is obvious.

**Step 3.** Find a pass where it moved on too quickly. Try each of the two remedies on its own. One is a higher effort setting. The other is a sentence in the system prompt:

```text
After each tool result, reflect on what it shows and plan your next step before you act.
```

**Review questions**

1. *What does an added round of thinking cost?* You pay for it as output first. For the remainder of the turn, you pay for it as input.
2. *The loop made eight requests. Did `max_tokens=16000` limit their total?* It did not. Each request had its own limit of 16000, and the parameter places no bound on the loop.
3. *Which feature addresses the whole turn?* A task budget gives Claude a target for the turn.